An agency keeps a PHP starter template that its engineers clone for every client chatbot, and the template is being rewritten for Claude Fable 5.2. The lead wonders whether handing declined requests to a backup model belongs in the template or should be added per project after a complaint.

It belongs in the template. New `claude-fable-5-2` code should include the server-side `fallbacks` parameter by default, because refusal fallbacks are opt-in and a refused request otherwise just stops. Three details make up the recommended setup: the request uses the beta messages call, the beta header is `server-side-fallback-2026-07-01`, and the fallback model is `claude-opus-4-8`.

```php
$client->beta->messages->create(
    model: 'claude-fable-5-2',
    maxTokens: 16000,
    messages: $messages,
    fallbacks: [['model' => 'claude-opus-4-8']],
    betas: ['server-side-fallback-2026-07-01'],
);
```

The server-side parameter applies where the provider supports it; other providers need a client-side retry.